`"disabled"` is not a supported thinking type on Claude Sonnet 5.6. Messages API code written for Claude Sonnet 5, Sonnet 4.6, Sonnet 4.5, Sonnet 4, Haiku 5.5 or Haiku 4.5 may still send `thinking={"type": "disabled"}` (shown in Python). Against `claude-sonnet-5-6`, that request gets a 400 `invalid_request_error`:

```text
"thinking.type.disabled" is not supported for this model. Use "thinking.type.adaptive" and to minimize thinking, set "output_config.effort" to "low".
```

Change the type to `"adaptive"`, or omit the field, and use `low` effort to minimize thinking.